**Our cost dashboard sums every `session.usage` event, and the totals look inflated. What are we doing wrong?**

You're adding running totals together. In Claude Managed Agents (beta), each `session.usage` event is a snapshot of the session's cumulative usage and tracked list cost, so a later snapshot already includes what an earlier one reported. Keep the most recent event for each session and replace the stored figures with it instead of summing.

The event carries the session's usage totals, and it includes the budget only if the session has one, so the dashboard has to cope with events that have no budget. When a budget is present, its amount is in cents: "500" means $5.